Judging the tool calls Claude produces requires no second endpoint in Inference hooks, which are available only to Claude Enterprise organizations. The AI security server receives the calls at the URL that already takes prompt frames (the transcript requests), with matching headers, signature and top-level fields. The decision is all or nothing, since one allow or deny answer applies to every listed call. This request is the tool call frame, and its `type` is `"tool_call"`.